**My script checks whether `"model"` is in `updated_fields` after I switch a Slack channel's Claude Tag model. It never matches. What am I missing?**

`ccr_agent_updated`, the Activity Feed event for a changed setting on a Slack channel or workspace, uses the feed's own names. A `model` change is listed as `default_model`. This Python dictionary translates four of the names back to settings:

```python
FEED_TO_SETTING = {
    "slackbot_version": "enabled",
    "default_model": "model",
    "default_environment_id": "environment_id",
    "guest_policy": "guest_policy",
}
```

`guest_policy` is the one that keeps its name. `slackbot_version` is easy to misread, since it means `enabled` changed. The `instructions` and `reply_mode` settings have feed names of their own as well. The Claude Tag API is a beta for Claude Enterprise organizations only.